SlickTrip, a Claude marketplace plugin that watches flight, hotel and seat prices, lets users manage their alerts after setting them. At any time a user can ask what they are tracking. They can change an alert's price bar or the channel that notifies them, and they can stop an alert. SlickTrip also lets a user share a trip as a link.